On Terminal-Bench 3, where a lone agent tackles one written task and tests grade it, older Claude Opus models mostly fail, so the pass rate decides what an upgrade saves. Anthropic's results at `high` effort:

| Upgrade | Tasks solved | Cost per solved task |
| --- | --- | --- |
| Claude Opus 4.7 to Claude Opus 4.8 | 7% to 15% | $183 USD to $63 USD |
| Claude Opus 4.8 to Claude Opus 5 | 15% to 41% | $63 USD to $28 USD |

The second upgrade is a 56% saving.